**Q: I'm new to Claude Code in VS Code. Is there a quicker way to point the chat at several files than typing each name?**

Select the files or folders in the VS Code Explorer, right-click, and choose "Claude Code: Add to Chat". The command @-mentions everything you selected in the chat. Claude Code 2.1.327 added this menu item on November 17, 2026, and it handles folders as well as individual files.

That release made one more VS Code change worth knowing if you come across older tool names: it removed unused tools from the IDE connection, namely openFile, saveDocument, getOpenEditors and related ones.